Before upgrading from Claude Fable 5.1, ask four questions. Does the code edit the system prompt, tools or earlier messages? A failed prefix check on thinking blocks now returns 400. Does it switch back to Claude Fable 5.1? The newer model's thinking blocks are silently dropped, and most other models can't read them either. Does it declare `computer_20251124`? Only Amazon Bedrock accepts that earlier computer use tool. Does it use the beta advisor tool? The upgraded executor, the model being advised, accepts only Claude Fable 5.2 or Claude Mythos 5.2 as advisor. These are the breaking changes in Claude Fable 5.2.